`no_searchable_history` is a recurrence value in the `ncr-writeup` skill of Anthropic's Claude for Manufacturing plugin, kept separate from `first_occurrence` (searched, nothing found) on purpose. It applies when there is no quality document library, or when the library holds nothing for the part. Claude is then told to say "no searchable history available" and never to say nothing. Following the plugin's shared file `absent-is-not-zero.md`, the skill reasons that silence reads as "no recurrence", a far stronger claim than the evidence supports.